A token has been sitting in `.env` since lunch, yet the container behind a moving company's quote-follow-up agent acts as if it doesn't exist.

In the Docker Compose stack of self-hosted Claude Managed Agents, the server container receives only the variables named in the `environment:` list of the `cma-server` service in `docker-compose.yml`. Passing one more credential takes three steps:

1. Add the variable's name to that `environment:` list.
2. Set its value in `.env`.
3. Run the command below, because a restart doesn't reread `.env`.

```bash
docker compose up -d
```

This route is meant for credentials. Unless the documentation says to, don't use a variable for a setting that belongs in the settings file, `compose.config.yaml`. If the file depends on that setting, `docker compose up` can fail, and the server stays down.